**Exercises: reasoning about prompt cost in Claude API apps**

Each scenario assumes a team with an eval that measures quality while it searches for lower cost. Cited figures are reference points to re-measure locally.

**1.** A team has time for one pass over its prompt. Should it tighten wording or review what each instruction makes the model do?

*Answer:* Review the instructions. Finding those that trigger redundant actions, such as duplicate lookups, re-deliberation or unneeded tool calls, comes before trimming words.

**2.** A new standing directive changes behavior just as intended, but cost per case stays flat. What explains it?

*Answer:* The directive is sent with every request, and its tokens have a price. An edit must be charged its own token mass at the real cache-adjusted price and come out ahead. A measured 650-character directive delivered exactly the predicted behavior and only tied on cost, since its per-request mass canceled the saving.

**3.** Engineers disagree about whether a forced-reasoning block affects results. What is an inexpensive way to settle it?

*Answer:* Run a two-cell ablation, with the cleaned opener in one cell and the cleaned opener plus the block in the other. In one measured run, cost differed by no more than 2% and the held quality gate tied exactly, so the block was dead weight at the scale that test could detect.

**4.** Users of a streaming product complain about waiting. Which prompt lever moves up the list?

*Answer:* Output-token prompting, because streamed tokens are directly perceived latency. One customer self-reported output-token cuts of about 11% with quality flat or up, which counts as a practitioner report rather than a benchmark measurement.